**Q: Which bouncers can the CrowdSec skill for Claude deploy? I use haproxy.**

Your setup is covered, since haproxy is on the list. The CrowdSec skill in the Claude marketplace covers bouncer deployment for seven targets: iptables, nftables, nginx, traefik, caddy, haproxy and apache. Bouncer deployment is one part of the CrowdSec operational lifecycle that the skill handles, next to installation and upgrades, hub collection management and WAF/AppSec setup. Requests are made in natural language, and the listing's own example for a bouncer is "Install CrowdSec and set up the nginx bouncer". The listing also says that the skill enforces a safety confirmation before destructive operations such as mutating firewall state.